A tool result near the end of a Claude API conversation may answer a call that Claude made earlier than the final three messages. Cutting the history down to a summary and those three messages would then discard the call. The same problem arises if an async tool call hadn't finished when the summary was written. Test for both whenever threshold compaction (beta header `compact-2026-01-12`) returns a `compaction` block and you plan to keep only the block plus the last three messages. If either test is positive, leave the list intact, add the response to it, and carry on with the request.